**How a Claude Code gateway authenticates upstream**

A gateway that relays Claude Code requests to Amazon Bedrock, Google Cloud's Agent Platform or Microsoft Foundry has to hold cloud credentials that include model access. One that relays them to the Anthropic API holds a Claude Console API key instead. Either way, the secret lives with the gateway and is what it forwards with. In an LLM gateway rollout for Claude Code this secret is called the provider credential, and the administrator obtains it before starting the rollout steps.